To fact-check a quote without losing the draft article, a newsroom assistant on `claude-opus-5-6` asks for another tab. The call arrives with an empty `input`, and the developer isn't sure what to send back.

That is `new_tab` from the browser use tool (`browser_toolset_20260801`). The application opens a tab, makes it active, and replies with one `browser_state` block listing all open tabs. The block needs exactly one `tab_opened` state change, whose `tab_id` matches the active entry:

```json
{
  "type": "browser_state",
  "tabs": [
    { "tab_id": "tab-1", "title": "Draft", "url": "https://example.com/draft" },
    { "tab_id": "tab-2", "title": "Wire", "url": "https://example.com/wire" },
    { "tab_id": "tab-3", "title": "", "url": "about:blank", "active": true }
  ],
  "state_changes": [{ "type": "tab_opened", "tab_id": "tab-3" }]
}
```

No text or image goes alongside it. From the active entry, the API writes `Created new tab with tab_id: tab-3, URL: about:blank. It is now the current tab.` for Claude.